`role` and `content` are the two keys of each message dictionary in the `messages` list that you pass to `client.messages.create` in the Anthropic Python SDK, as when calling Claude through Google Cloud's Vertex AI. `role` is either `"user"`, for content written by humans, or `"assistant"`, for content that Claude generated. `content` holds the actual text of the message. A user message looks like this:

```python
{
    "role": "user",
    "content": "What is quantum computing? Answer in one sentence"
}
```